Marcus, an engineering manager, wanted to know how far Claude had got on a refactor that he'd requested in Slack. He opened a new thread, asked for progress, and got a reply showing no knowledge of the refactor at all.

That result follows from how Claude Tag works: asking in a new thread starts a second session, and that session knows nothing about the first. To check progress, Marcus should go back to the thread where the task is running and reply there:

```text
Status check — what's done and what's left?
```

This reply reaches the session doing the refactor, which has the full context. Since Claude is already working in that thread, the message needs no @-mention.